After a long planning workshop, a product manager at a mobile games studio faces a stack of wiki pages to digest and dozens of tickets to open one by one. His studio uses Atlassian's Jira for work items and Confluence for pages.

Both were among the services covered when Anthropic launched Claude's Integrations on May 1, 2025. Integrations are a way to connect apps and tools to Claude. According to Anthropic, with access to Jira and Confluence, Claude can collaborate with a user on building new products and on managing tasks more effectively. It can also summarize and create multiple Confluence pages and Jira work items at once. That batch ability addresses his backlog: once the tools are connected, he can ask Claude to summarize several pages and create several work items together.